On an overnight shift, a site reliability engineer uses Claude Code to query a monitoring service through an MCP server. The result is a long series of request counts by time, and he would rather see the shape than scan the numbers.

The built-in `easel` mod draws charts in the transcript. A mod is a Claude Code plugin whose behaviour lives in a hooks module, and `easel` is one of the seven that ship inside Claude Code. It works in two ways. It gives Claude a chart tool, and it adds automatic charts under MCP results that are metrics over time. The engineer's request counts fit the second case, which puts a chart under the result in the transcript. The mod's code is published in `mods/easel` in the anthropics/claude-code repository.